A dropdown with two versions stops the author of a plant-care chatbot partway through linking his Azure VM to the Claude API. The Claude Console's **Connect workload** wizard has preselected v1 under **Token issuer**, and he assumes the preselected choice is the recommended one.

That default serves Microsoft Entra tenants whose existing registrations emit v1.0 tokens. His audience app registration was created with `api.requestedAccessTokenVersion=2`, so its tokens are v2.0, and he should switch the selector to **v2.0 (login.microsoftonline.com)**.

The choice determines the `issuer_url` of the federation issuer, the Workload Identity Federation record that identifies his tenant to Anthropic. For v2.0 tokens it is:

```
https://login.microsoftonline.com/<TENANT_ID>/v2.0
```

The registered URL has to match the token's `iss` claim exactly. Decoding a sample token settles any doubt: a `ver` claim of `2.0` goes with this URL, while `1.0` means the claim names and values differ.